When the thing to get rid of on Claude Platform is a skill rather than one version of it, the request needs no version in its path. The URL stops right after the skill's ID, and the method is `DELETE`:

```
DELETE /v1/skills/{id}
```

In the Skills API, the set of endpoints that manages skills and their versions, this call goes by the name Delete Skill.